**Which field ties a Claude API workspace to its customer-owned storage bucket?**

Look under the workspace's `inference_data_privacy` for the `external_storage_id` fields. A workspace is affected by a bucket failure when the bucket's ID appears in one of them.

To run the match after an `external_storage.failed` event (organization webhooks, beta):

1. Take the bucket ID from the event's `data.id`. It starts with `estrg_`.
2. List your workspaces through the Admin API with `include_default=true`, and send the `anthropic-beta: efs-2026-10-01` header.
3. Keep every workspace where an `external_storage_id` under `inference_data_privacy` equals that ID.

You have to do this lookup because the event itself doesn't say which workspaces use the bucket.